**Q: I assumed the Claude Agent SDK is locked to a coding-assistant persona because Claude Code sits underneath it. I'm building a business-advisor agent. Can I get away from the software engineering focus?**

Yes, and output styles are a way to do it. An output style is a markdown file in `.claude/output-styles/` that defines how the agent writes. It modifies the system prompt that Claude Code has underneath and leaves out the parts focused on software engineering. That gives you more control when your use case lies outside software work.

The Claude Cookbook's chief of staff agent, an advisor to a startup CEO, uses an `executive` style. In Python, set `settings='{"outputStyle": "executive"}'` in `ClaudeAgentOptions` and include `setting_sources=["project"]`, which is required to load the style definition.